Most of the names on a sales operations analyst's prospect lists lead nowhere, and the lists cost a lot to assemble. She wants to know how much an automated check could realistically change. Cox Communications faced unreliable, expensive lead lists too, and made them the first problem it tackled on top of The Cube, its six-layer, AI-curated data architecture. Cox built a validation pipeline that uses Claude to research and verify each lead, turning messy lists into clean, usable records. The results Cox reported in Anthropic's June 29, 2026 case study were an 86% drop in the cost to validate and enrich a lead, accuracy up from 18% to 97%, and processing in under a minute per lead, so that sellers spend their time on prospects worth pursuing.